**Laying out folders before writing any tunnel YAML**

Ahead of the compose file, a host that will run Claude Platform MCP tunnels (research preview) with programmatic access gets a project directory holding two subfolders. One line, `mkdir -p mcp-tunnel/{config,data}`, builds them, and `cd mcp-tunnel` enters the parent. Only `data/` has its ownership changed. The reason is that the stack's containers do not run as root: they use UID `65532` and must be able to write there. The step that grants this is the `chown` below.

```bash
sudo chown 65532:65532 data
```